A database table at a museum audio-guide company stores Anthropic's follow-up messages about flagged usage. It has a required column for one case ID and a 500-character text column. Some inserts fail, and others lose their endings.

The schema doesn't match a Safety Notice, the message format in Enterprise Frontier Safeguards (beta). Its `case_ids` field is a list holding the `id` of each Safety Case (a request to investigate messages) that the notice concerns. The list can have several entries, or it can be empty, which means the notice is about the organization as a whole:

```json
"case_ids": []
```

The developer needs a one-to-many link that permits zero cases. The `message` field, which is the text of the request, warning or question, runs up to 2,000 characters, so the column must grow. That text never quotes a Transcript, the readable copy of a flagged message.